**Q: I assumed the business snapshot in Anthropic's commerce-agents repo has everything, including margins, inventory and ad spend. Doesn't it?**

It doesn't. The merchant agent's `performance-insights` skill in anthropics/commerce-agents says that the snapshot, returned by `get_business_snapshot`, does not carry margin, stock or campaign figures. Those come from other tools. Margin and stock come from `get_pricing_context` and `get_listing`. Campaign spend and revenue come from `get_campaign_performance`. What the snapshot does supply is the headline figures for the period, the prior period with its change percentages, and the alert counts, so a question about margin, stock or campaigns needs those additional reads.